Switch, run one command, switch back: that is Mei's routine whenever she checks which models her pottery-marketplace's second workspace lists. Twice she has skipped the last step and run later commands in the wrong place.

Once she has signed in under a named profile such as `other-ws`, the `ant` CLI lets her use it for a single command. A profile is a stored sign-in tied to a workspace. Either form works:

```bash
ant --profile other-ws models list
ANTHROPIC_PROFILE=other-ws ant models list
```

Later commands still use the active profile, which for her is `default`. The two forms differ when `ANTHROPIC_API_KEY` or `ANTHROPIC_AUTH_TOKEN` is set, because either variable takes precedence over a profile named by `ANTHROPIC_PROFILE`. With the latest version of `ant`, `--profile` makes requests ignore both variables, unless a key or token is piped to the command.